**How to pick scopes for Zoom Phone account and alert endpoints**

These steps use the granular-scopes reference that ships with the Zoom plugin (`partner-built/zoom-plugin`) in Anthropic's knowledge-work-plugins repository. The reference matches Zoom API endpoints to granular OAuth scopes, the permission strings associated with each call.

1. Start with the suffix. Every scope in the Zoom Phone Accounts and Alerts tables begins with `phone:` and ends in either `:admin` or `:master`. Those two tables list no scope without a suffix.

2. To read account configuration, use the scope for List an account's Zoom Phone settings, which is `phone:read:list_account_settings:admin` or `phone:read:list_account_settings:master`.

3. To manage the phone numbers for an account's customized outbound caller ID, choose by operation. Adding numbers uses `phone:write:customized_number`, listing them uses `phone:read:list_customized_number`, and deleting them uses `phone:delete:customized_number`. Attach the suffix to each, as in `phone:write:customized_number:admin`.

4. To work with alert settings, match the endpoint. Add an alert setting uses `phone:write:alert_setting`, Get alert setting details uses `phone:read:alert_setting`, List alert settings with paging query uses `phone:read:list_alert_settings`, and Delete an alert setting uses `phone:delete:alert_setting`. Each of these also needs `:admin` or `:master` at the end.

5. Check singular and plural spelling. The caller ID list scope ends in the singular `list_customized_number`, while the alert and account list scopes use the plurals `list_alert_settings` and `list_account_settings`.

A read-only selection across both tables, in `:master` form, looks like this:

```
phone:read:list_account_settings:master
phone:read:list_customized_number:master
phone:read:list_alert_settings:master
phone:read:alert_setting:master
```